"Stop using your bucket" is the procedure for removing Anthropic's access to a customer-owned bucket in Enterprise Frontier Safeguards (EFS), which is in beta. There are steps for Amazon S3 and for Google Cloud Storage, and they must be followed in order. For Sealed Safety Data (prompts, responses, and model reasoning encrypted in Anthropic's format), removing access means that requests in the affected workspace may be refused until access is restored.